**`expiresAt`**

`expiresAt` is an optional numeric field in a Claude Desktop bootstrap response, the JSON configuration that an organization's bootstrap server returns. It holds the Unix epoch time after which the client should re-fetch the document. A number ≥ 10¹² is read as milliseconds, and a smaller number is read as seconds. If the field is omitted, the app caches the response for 1 hour. The value below is under 10¹², so it is in seconds:

```json
{
  "inferenceProvider": "gateway",
  "expiresAt": 1778700000
}
```